A coding-tutorial product has an agent look at a learner's editor and report which file is open. The developer asks "What's on the screen?" and never sees the agent take a closer look, even though the lettering is tiny.

The computer use toolset for Claude, `computer_toolset_20260801`, includes a `zoom` action that inspects a region of the display at full resolution. It is meant for questions about small text or specific UI elements that aren't legible at the screenshot's default resolution: file names in a sidebar, tab titles, status-bar text, line numbers, and button labels.

When zooming doesn't happen as expected, Anthropic suggests asking about a specific region or element rather than the screen as a whole. Here, "What file name is highlighted in the left sidebar?" or "What line number does the status bar show?" names the target directly.